**One adapter talks to Claude through the OpenAI SDK, another through Amazon Bedrock. Can both send the user profile ID the same way?** *I was hoping for a single body field everywhere.*

No, the two go in opposite places. The user profile ID is the `uprof_` value that attributes a request to one of your end customers.

For OpenAI SDK compatibility requests, put it in the `anthropic-user-profile-id` header. The `/v1/chat/completions` endpoint ignores a `user_profile_id` field in the request body, so a body-only approach leaves those requests unattributed.

Amazon Bedrock is the reverse: there the ID belongs in the request body rather than in the header. Your two adapters therefore need different code for this, header for the OpenAI-compatible one and body for the Bedrock one.